**Q: Our planner spends over an hour every morning stitching spreadsheets together before the production meeting. Am I right that this is the job the `daily-production-report` skill in Claude for Manufacturing is aimed at?**

Yes, that is the job it describes. According to the skill file for `daily-production-report` in the Claude for Manufacturing plugin, every plant runs a morning production meeting, and somebody spends 60 to 90 minutes before it putting together the same report by hand, out of the same four or five exports. The file then says, "This is that report." The 60 to 90 minute figure is the skill file's own description of the manual work.